**Q: I keep seeing `/policy-diff` mentioned alongside Anthropic's legal tooling. What is it and what does it actually do?**

`/policy-diff` is a skill in the regulatory-legal plugin, also called the Regulatory Counsel plugin, which lives in Anthropic's GitHub repository anthropics/claude-for-legal. It takes one specific regulatory change and diffs it against an organization's indexed policy library. The aim is to answer two questions: which policies the change touches, and what the gap is between "what the reg now requires" and "what the policy says." As with everything the plugin produces, the result is a draft for attorney review and not a legal conclusion.